Transcripts that persist until you delete them are part of how sessions work in Claude Managed Agents, since sessions are stateful resources. On the question of zero data retention, abbreviated ZDR, the beta product is classed as not eligible. The only configuration excluded from that classification is self-hosted Managed Agents running under Legacy ZDR.